Oleg, a backend developer on a Linux desktop, copied a teammate's Mac script that starts Claude Code with a prepared request through the macOS `open` command. He needs the equivalent for his own machine.

On Linux the command is `xdg-open`, which most desktop environments provide. It passes a Claude Code deep link, meaning a `claude-cli://` URL, to the handler that Claude Code has registered:

```bash
xdg-open "claude-cli://open?repo=acme/payments&q=review%20open%20PRs"
```

On success, a new terminal window opens with Claude Code running and the prompt pre-filled. If the shell reports that `xdg-open` isn't found, Oleg installs the `xdg-utils` package, for example with `sudo apt install xdg-utils`. Minimal server images, containers and WSL distributions often leave it out. Without a desktop environment, `xdg-open` may have nothing to dispatch to.